**Four questions Ruby developers ask about streaming from the Claude API**

*Can I add `stream: true` to my existing `create` call?*
No. In the Anthropic Ruby SDK, `client.messages.create(..., stream: true)` raises `ArgumentError`. Streaming has its own method, `client.messages.stream`, and the call has to move there.

*My request depends on a beta feature. Do I lose the streaming helpers?*
They remain available. Use `client.beta.messages.stream(..., betas: [...])` and list the betas the request needs. The beta stream has the same helpers as the one from `client.messages.stream`, including `stream.text` and `stream.accumulated_message`.

*What do I get when I iterate over the stream itself?*
On a new stream created with `tools:`, `stream.each` yields two kinds of objects: the raw events, and helper events. A loop can test an event's class to pick out the kind it cares about, for instance `event.is_a?(Anthropic::Streaming::InputJsonEvent)`.

*Tool input reaches me in pieces. Must I join and parse them myself?*
That work is already done in the accumulated message, which holds tool input in parsed form. Walk its content blocks and select the tool-use blocks:

```ruby
stream.accumulated_message.content.each do |block|
  puts block.input if block.type == :tool_use
end
```

The comparison is against the symbol `:tool_use`, and `block.input` is the parsed input of that tool call.